A prompt that asks for a `category` field while the schema requires `label` is the kind of mismatch to look for when a Claude API structured-output request fails a second time. Prompt and schema should request identical keys and values. The first failure on Claude Opus 5.6 or Claude Sonnet 5.6 calls for less: sending the request again can work, as a new thread if a message thread is in use, though any server tools can execute once more. This sequence applies to responses carrying `stop_reason: "schema_enforcement_failed"`.